**Q: None of the Claude client apps will start for anyone in our Claude for Government organization. Before I blame the installs, could this be an admin setting?**

It could. Open **Settings > Readiness** in the organization admin portal and look at the **Enable a product** check. When it is unfinished, no Claude product is enabled for the organization. Examples of such products are Claude Desktop, Claude Code, and Claude for Microsoft 365. With nothing enabled, no client application can start.

The fix is made on the **Config** page, and either you as the organization owner or your tenant administrator can make it by enabling a product for the organization.